**Q: In Go, after `client.Messages.New` returns, I can't find a list of references on the response object. My request included retrieved passages as search results. Where should I be looking?**

Look one level down, inside the content blocks. When you give Claude `search_result` blocks (your own retrieved text) with citations enabled, the Anthropic Go SDK attaches the cited text to the individual `TextBlock` values in the response. Each text block carries its own `Citations` field, so loop over `response.Content` and read that field on every text block:

```go
for _, block := range response.Content {
    switch variant := block.AsAny().(type) {
    case anthropic.TextBlock:
        fmt.Println(variant.Text)
        fmt.Printf("%+v\n", variant.Citations)
    }
}
```

Since the citations travel with each block, you can display a piece of the answer next to the text it cites.